# How to read every page of a list response with the Anthropic PHP SDK

The Claude API splits the results of its list methods into pages. In PHP, the Anthropic SDK (`anthropic-ai/sdk`) attaches auto-paginating iterators to each list response, which saves you from asking for one page after another by hand.

**Step 1: make the list call.** This example lists message batches through the client's `beta` namespace:

```php
$client = new Client();

$page = $client->beta->messages->batches->list(limit: 20);
```

**Step 2: choose an iterator.** To look only at the page that just came back, loop over `getItems()`:

```php
foreach ($page->getItems() as $item) {
    echo $item->id, PHP_EOL;
}
```

When you need the complete set, loop over `pagingEachItem()` instead. It covers the current page and all pages after it, and it sends more network requests to get them:

```php
foreach ($page->pagingEachItem() as $item) {
    echo $item->id, PHP_EOL;
}
```

**Step 3: make the extra traffic visible.** A single `pagingEachItem()` loop can hide several HTTP requests, and the SDK gives you two ways to observe them. The first is OpenTelemetry tracing: once your application has registered an OpenTelemetry tracer provider, the SDK emits one span per request that it sends. The second is middleware, which is your own code run around every HTTP request leaving the client. You supply it through the `middleware` request option, either as a callable taking the request and `$next`, or as an object whose class implements `Anthropic\Middleware` with a `handle()` method of that same signature.